A scooter-sharing company deploys its support bot in a new AWS region whenever it enters a new market. Its deployment script contains a hand-maintained lookup table, copied from the Amazon Bedrock regions list, that decides where calls to Claude can be sent. Each launch begins with someone rechecking that table.

Region availability works differently on Claude Platform on AWS, the Claude API that Anthropic operates and that customers access through an AWS account. It is available in all AWS commercial regions. Both Amazon Bedrock integrations, `bedrock-mantle` and `bedrock-runtime`, follow the Amazon Bedrock regions list instead.

After migrating, the script can place any commercial region into the base URL `aws-external-anthropic.{region}.api.aws` without consulting the Bedrock table. The availability covers commercial regions only. To pin inference to a specific geography, the bot sets the `inference_geo` parameter on each request.